**Is there a way to ask Claude questions about our company's planning numbers if we keep them in Abacum?**

Yes. Abacum is listed as a plugin in the Claude marketplace, at claude.com/marketplace/plugins/abacum-ai. The listing says that you can ask Claude about your business and get answers straight from your Abacum data. Abacum describes itself there as "the AI-native business planning platform." In practice the plugin is a set of tools, such as `abacum_search` and `abacum_get_scenarios`, that let Claude look things up in Abacum when you ask a question. The page also advises using plugins only from developers you trust, since Anthropic does not control which tools developers make available.